# Questions admins ask about Claude Tag custom connectors

**Our organization already added an MCP server on claude.ai. How do I use it in Claude Tag?**
Go to **Organization settings > Claude Tag**, select the **Claude's connectors** tab under **Claude's access**, and click **Add**. A server that your organization added on claude.ai carries a **Custom** badge in the list, and you can select it directly.

**When does Claude start using a newly connected server?**
Claude can use the server's tools in new threads, wherever the connector applies. New threads pick up a custom connector on their own.

**How do I confirm that the connector works?**
Open a new thread in a channel where the connector applies and request a small read against the API:

```text
@Claude can you reach api.example.com? Try a GET on /health.
```

Follow up in the service's own audit log, which should show the call under your service account.

**Where do I look if Claude reports that the credential is unusable?**
Custom connectors are listed under **Custom hosts** on the **Claude's connectors** tab. Open the connector and check the **Access from** table. If it reads **Not enabled**, no allow rule is sending the credential yet, so click **Enable** and confirm.

**What happens to a credential that a teammate sends through a setup link?**
It waits with the status **Approval needed** until an admin acts on it. Find it on the **Requests** tab of **Notifications** or **Home** in admin settings, click **Review**, and then click **Approve**.